**Q: We reach Claude through a gateway in our Claude Desktop deployment. My understanding is that turning on `toolSearchEnabled` brings the other experimental Claude Code betas with it. Is that right?**

Not as of Claude Desktop v1.40609.0 (2026-08-27). That release changed the `toolSearchEnabled` key on gateway deployments so that it enables tool search alone. Other experimental Claude Code betas stay suppressed when the key is on. The change was listed for third-party (3P) deployments and is specific to those that use a gateway. If you want tool search without the other experimental betas, `toolSearchEnabled` gives you that on this version. It won't serve as a switch for those other betas.